**Q: Claude's "Add custom connector" dialog wants a URL. Can I just type the service's domain name?**

No, a bare domain is not what the dialog asks for. A Custom Connector links Claude to a remote MCP (Model Context Protocol) server, and it needs the server's complete URL, including the `https://` protocol and any necessary path components. That URL should be provided by the server's developer or administrator, so ask them for it. A complete URL looks like this:

```text
https://example-server.modelcontextprotocol.io/mcp
```

It begins with `https://` and ends with the path `/mcp`. Enter everything you were given, path included, then click "Add".